Yusuf generates server configuration from templates. One draft cuts off unattended Claude work after 5 minutes, another wraps the number in quotes, and a third uses `0` to mean "never". He needs to know which of these will work.

The file is `/etc/claude-desktop-ssh/settings.json`, which sets the time limit for no connection on a Linux host used for Claude Desktop SSH remote sessions (Claude Desktop 6.6395.0 or later on each device). Its `unattendedLimitMinutes` value must be a whole number of minutes with no quotes:

```json
{"unattendedLimitMinutes": 60}
```

Values from 1 to 14 count as 15, so the 5-minute draft gives 15 minutes. More than 43200 (30 days) counts as 43200. `0`, a negative number, a fraction, and an empty file are errors. The quoted and zero drafts both break the rules, and a file that does so blocks new Claude Code engines on the host until root fixes it.